After a configuration update, a data analyst named Tomas notices that one plugin's tools no longer start in his Code sessions, though his other plugins work. The plugin that failed ships its MCP server as a `.mcpb` file. His company runs Claude Desktop on 3P.

Two configuration keys can produce this result. In Claude Desktop 20.10192.0 or later, a Code session doesn't start the servers that plugins bundle as `.mcpb` or `.dxt` files when either of these holds:

- `isDesktopExtensionEnabled` is set to `false`.
- `isDesktopExtensionSignatureRequired` is set to `true`.

Either setting is enough without the other. Tomas can confirm his app version and ask his administrator whether one of the two keys changed. An administrator who wants such packaged servers kept out of Code sessions can use either key, on devices at that version or newer.